A systems administrator at a university moved a meeting-transcription bot to a new server. The signing code is unchanged, but the first connection to Zoom now drops the moment the opening exchange finishes.

The partner-built Zoom plugin's RTMS Bot guide, in Anthropic's knowledge-work-plugins repository, lists two checks beyond the signature and timestamp for a signaling handshake that closes immediately. Signaling is the first WebSocket that a Real-Time Media Streams (RTMS) bot opens, using a URL that arrives in the `meeting.rtms_started` webhook.

She should verify that `WEBHOOK_SECRET_TOKEN` matches the Zoom Marketplace configuration. She should also check that the signaling URL has not expired, because the guide notes that this URL has a short TTL (time to live). If the bot sat on the URL for a while before connecting, expiry is worth ruling out.